Self-hosted sandboxes and cloud sandboxes are two places an agent can work in Claude Managed Agents (beta). A self-hosted sandbox runs on the developer's own infrastructure and contains whatever the worker there provides. A cloud sandbox, used by a `cloud` environment, is an isolated Linux container on Anthropic-managed infrastructure that arrives with programming languages, databases and utilities usable without installation. The cloud sandbox's software list and specifications do not carry over to self-hosted ones.